# Questions and answers: a session history page with the Claude Agent SDK for Python

*A `SessionStore` is an adapter that holds session transcripts, for example in a remote store.*

**My older sessions exist only on local disk. How do they get into the store?**
Version 0.1.65 added `import_session_to_store()` for that migration. The function takes a local on-disk session and replays it into a `SessionStore` adapter of any kind.

**The list page makes one round-trip per session. Can that be reduced?**
Yes, if the store maintains summary sidecars, meaning summaries updated at append time. Version 0.1.65 added the `fold_session_summary()` helper and the protocol method `SessionStore.list_session_summaries()`. A store with sidecars could then serve `list_sessions_from_store()` with no full transcript loads, which cut round-trips for N sessions from N to 1 and made list views O(1) per session.

**Must every adapter implement `list_session_summaries()`?**
No. It is an optional method of the protocol.

**How can my application record whether a turn finished or was cancelled?**
Read `ResultMessage.terminal_reason`, which version 0.2.126 added to report why the query loop ended. It mirrors `SDKResultMessage.terminal_reason` in the TypeScript SDK. Cancellation through `ClaudeSDKClient.interrupt()` shows up as either `"aborted_streaming"` or `"aborted_tools"`, so check for both.

```python
def status_label(result):
    if result.terminal_reason in ("aborted_streaming", "aborted_tools"):
        return "Cancelled"
    return result.terminal_reason
```

Other values include `"completed"` and `"max_turns"`. Those four are examples and not the full set, which is why the function passes other values through.